**Q: Where do test files for a Claude Code mod go, and what do I name them? My run just said "declares no test(): nothing ran".**

That message means one of your test files has no `test()` call in it. Every test file needs at least one, or the `claude plugin test` run fails with `declares no test(): nothing ran`.

As for naming and placement, give the file a name that ends in `.test.ts`, such as `first-mod.test.ts`. It can live anywhere in the plugin directory, for example at `first-mod/tests/first-mod.test.ts`. The file imports the test kit, a test library in the `claude-code/testing` module:

```typescript
import { expect, test } from 'claude-code/testing'
```